The operations plugin is an add-on in Anthropic's open-source financial services plugins for Claude. It parses KYC (know your customer) documents and checks them against a rules grid. As with the other add-ons in the repository, it builds on the financial analysis core plugin, which provides the shared tools and data connectors and should be added before it.